# How to verify an EFS setup when your platform holds the bucket

Use this procedure when your platform offers Enterprise Frontier Safeguards (EFS) for Claude, holds the storage bucket, and is about to serve its first EFS customer. Verification comes before any real request.

1. **Send test requests.** Put the customer's user profile ID in the `anthropic-user-profile-id` header and send the requests through the workspace with EFS on.
2. **Keep the content harmless.** Anthropic attributes the test requests to the customer whose ID they carry. Leave protected health information out as well, since it may never go to a workspace with EFS on.
3. **Watch the bucket.** The setup works when new objects show up under `slab/` or under `safeguards-data/slab/`.
4. **Wait 10 minutes.** Count from the first new object, and only then begin real traffic.
5. **If nothing arrives, check the bucket.** There is one set of checks for an Amazon S3 bucket and another for a Cloud Storage bucket. Follow the set that matches your storage.

## When to use a different check

Watching for new objects is the wrong test in two situations. If another workspace already sends data to your bucket, follow "Check your setup" in the EFS setup guide. If the customer holds their own bucket, use the check for a linked workspace.